Buying a first home, renewing an existing mortgage and refinancing are three moments when a Canadian borrower may want to compare rates. One plugin in the Claude marketplace addresses people in all three situations, offering real-time rate comparisons that its listing says help save them time and money. The plugin is Ratehub Mortgage, which focuses on mortgage rates in Canada.